**Q: The regular Go tool runner has `NextMessage()` for going turn by turn. What's the equivalent when streaming from Claude?**

Use `NextStreaming()`. It is the step-by-step method on `BetaToolRunnerStreaming`, the Anthropic Go SDK's streaming tool runner, which you create with `client.Beta.Messages.NewToolRunnerStreaming`. Pair it with `IsCompleted()` as the outer loop condition, and range over the events that `NextStreaming(ctx)` yields, each with an error value:

```go
for !runner.IsCompleted() {
	for event, err := range runner.NextStreaming(ctx) {
		// Handle streaming events...
	}
}
```

The completion check differs from the non-streaming `BetaToolRunner`, where a `nil` message from `NextMessage()` marks the end. In the streaming loop, you keep going until `runner.IsCompleted()` returns true.